The privilege-log-review skill (litigation-legal plugin, Anthropic's claude-for-legal repository) explains its handling of uncertain entries with the instruction "Prefer the recoverable error." It compares the two possible mistakes to doors. Under-marking a document waives privilege, which the skill calls a one-way door. Over-marking is corrected by the attorney in review, which makes it a two-way door. On that reasoning Claude is told to keep the privilege designation on an uncertain entry and flag it for the attorney.